**How do acronyms and digits in a Java class name affect the Claude tool name?**

*Half our classes have names like `ParseJSON`, and I'd rather not find the rules by trial and error.*

When the Anthropic Java SDK derives a tool name from a class passed to `addTool()` on the beta `MessageCreateParams` builder, it lowercases every letter. Whether an underscore lands in front of an uppercase letter depends on the neighboring characters:

- The previous character is a lowercase letter: an underscore is added, so `ParseJSON` gives `parse_json`.
- The previous character is uppercase and the next is lowercase: an underscore is added, so `MyJSONParser` gives `my_json_parser`.
- Any other situation, such as following a digit: nothing is added, so `S3Upload` gives `s3upload`.

An acronym therefore stays together instead of being split letter by letter. Use these forms when matching `toolUseBlock.name()`.